# Pull request template: fixes for preserved-thinking breaks

Copy this template into any pull request that changes how your harness builds Claude API requests in order to stop thinking blocks from failing the prefix check. The check compares the conversation before a replayed `thinking` block with what the block's `signature` recorded. All measurements assume the `thinking-binding-controls-2026-08-01` beta, without which the response has no `input_transformations` field.

**Cause addressed (exactly one):** ______
A diff that fixes two causes cannot be attributed or reverted separately. Split it, and re-measure after each part.

**Replayed-thinking count for this run:** ______
Fill this in before any drop figure, on every run. A conversation's first request replays nothing, a short turn may return no thinking block, and a harness that strips thinking leaves the check nothing to examine. A low drop count from such traffic proves nothing.

**Conversations with a first break, before and after:** ______
**Turn of the first break in each:** ______
Reviewers reject entries-per-request figures. One stale block fails again on every later request, so that number only climbs as conversations get longer.

**Data source for the drop figures:** ______
The answer must be `input_transformations` in the response body, which is the contract. The diagnosis header is best-effort and unpublished. A drop that arrives with no header is still a drop, and a pipeline that reads only the header misses it.

**If `prefix_mismatch_behavior: "drop_block"` is active in production:**
Responses per session whose `input_transformations` has a `prefix_binding_mismatch` entry: ______
That setting keeps requests succeeding without fixing the edit, so link the ticket that tracks the remaining edit: ______